Someone who wants their own water tracker on an iPhone or iPad Home Screen can describe it to Claude in a regular chat ("Make me a water tracker widget") or pick a template under Settings > Widgets in the Claude app. An incognito chat won't work for this. The result is a custom widget, a beta feature of Claude for iOS for Pro, Max, and Ultra subscribers. It is a different thing from the Claude widget that opens a new chat, starts dictation, or starts a photo.